**More headroom or no ceiling: restarting work after the cap**

When spending reaches the cap, a budgeted session in Claude Managed Agents (beta) pauses, and the developer has two ways to continue it. Granting more headroom keeps a limit in place: the update carries a fresh amount in cents, where "500" stands for $5, and that `max_list_cost` has to exceed the consumed list cost strictly. Taking the ceiling away entirely is done with `"budget": null`, and it can't be undone. After either update the paused work picks up automatically.